A cloud administrator is rolling out Claude Code on Amazon Bedrock at a logistics firm whose proxy inspects TLS traffic. He expects certificates to matter only once people start sending prompts, but the setup wizard's checks already fail with a certificate error before anyone gets that far.

On Amazon Bedrock, Claude Code sends its own requests to AWS in addition to model requests. These include the STS and SSO role-credential calls, model discovery, and the setup wizard's checks. All of them depend on the same certificate configuration as Claude Code's API requests.

So he looks at that one configuration. If the message says to set `NODE_EXTRA_CA_CERTS`, he exports the firm's certificate authority bundle and points Claude Code at it with `NODE_EXTRA_CA_CERTS=/path/to/ca-bundle.pem`. He doesn't set `NODE_TLS_REJECT_UNAUTHORIZED=0`, which disables certificate validation entirely.